**`ant files upload --file` takes a bare path**

`--file` on `files upload` is one of the Anthropic CLI flags that natively take a file path, so it accepts the path with no `@` in front. The `@` prefix serves another purpose in `ant`: it inlines file contents into stdin bodies and structured flag values. Any flag whose value is natively a path follows the same rule as `--file`.

```sh
ant files upload --file ./scan.pdf
```